Reorganizing Google Drive with Claude's help does not require downloading files or uploading anything. The work happens in place, in the ordinary Drive web interface, where files can be viewed, new folders made and items moved around just as a person would do it. This in-browser way of working is how Claude in Chrome, the Claude browser extension, handles a Drive cleanup.